Even when the executor and advisor form a valid pair, a request using the Claude API's beta advisor tool can still fail with `400 invalid_request_error`. Some advisor models, Claude Opus 5.6 among them, require data retention, and the error appears if the organization doesn't satisfy that requirement. The change to make is in the tool definition's `model` field, which names the advisor that gives planning guidance: replace `claude-opus-5-6` with `claude-opus-5-5`.

```json
{
  "type": "advisor_20260301",
  "name": "advisor",
  "model": "claude-opus-5-5"
}
```